**For `new_tab`, isn't listing the new tab in `tabs` enough? A separate "opened" entry looks redundant.**

Both are required. A successful `new_tab` result in Claude's browser use tool (`browser_toolset_20260801`) is one `browser_state` block, and its `state_changes` must hold exactly one `tab_opened` entry. The `tab_id` in that entry has to be the same as the one on the tab carrying `active: true`, since `new_tab` opens a tab and makes it the active one. Zero `tab_opened` entries, two of them, or one naming a background tab all break the rule.

```json
{
  "type": "tool_result",
  "tool_use_id": "toolu_01WvHSbQVV9j5nWGvTmk4vNL",
  "toolset_name": "browser",
  "content": [
    {
      "type": "browser_state",
      "tabs": [
        { "tab_id": "tab-1", "title": "Documentation", "url": "https://example.com/docs" },
        { "tab_id": "tab-3", "title": "", "url": "about:blank", "active": true }
      ],
      "state_changes": [{ "type": "tab_opened", "tab_id": "tab-3" }]
    }
  ]
}
```